Roughly 30 days after launch was the removal timeline announced on May 28, 2026 for the faster output option on Claude Opus 4.6, which was deprecated that day. Users were told to move to the equivalent on either Claude Opus 4.7 or Claude Opus 4.8. The Claude Opus 4.8 option had just become available, limited to the Claude API and still in research preview. The feature in all three cases was fast mode.